**Tracing prompting changes through the Opus line**

*I'm putting together an internal talk and had assumed the Opus point releases prompt identically to Opus 5. Anything I should correct?*

Correct that assumption, since each release has its own guide and its own differences. Claude Opus 5 departs from prior Opus models in response length and verbosity, user-facing progress updates, written deliverable length, task scope and over-verification, subagent control and self-correction.

Claude Opus 5.5 is compared with Claude Opus 5. Its differences include prompts written for thinking disabled and tools for complex visual inputs, along with effort calibration, user-facing progress updates and safeguard refusals.

Claude Opus 5.6 is compared with Claude Opus 5.5, and differs in effort, research and long agent tasks, progress updates, the detail and length of written work, and safeguard refusals.